**Design note: typing the write calls of a Claude Tag bundle tool**

An internal TypeScript tool needs three commands for Claude Tag bundles: add a domain, add a target and remove a domain. Domains and targets are collections nested under a bundle, and the Anthropic TypeScript SDK manages them with beta methods under `client.beta.organization.claudeTag.bundles`. This note fixes the call, endpoint and result type for each command.

| Command | Method | Endpoint | Result type |
|---|---|---|---|
| Add domain | `domains.create` | POST /v1/organizations/claude_tag/bundles/{bundle_id}/domains | `BetaClaudeTagBundleDomain` |
| Add target | `targets.create` | POST /v1/organizations/claude_tag/bundles/{bundle_id}/targets | `BetaClaudeTagBundleTarget` |
| Remove domain | `domains.delete` | DELETE /v1/organizations/claude_tag/bundles/{bundle_id}/domains/{domain_id} | `BetaClaudeTagDeletedBundleDomain` |

**Inputs.** Both add commands ask the operator for a bundle identifier, since each `create` method begins with `bundleID`. The remove command also needs the identifier of the domain, because `domains.delete` begins with `domainID`.

**Outputs.** No two commands share a result type. Creating a domain and deleting a domain concern the same resource, but deletion returns its own `BetaClaudeTagDeletedBundleDomain` type, so the tool handles it separately. In these names, the word `Deleted` comes after `BetaClaudeTag` and before `Bundle`.

**Calls.** Here `params` stands for the parameters of each request.

```ts
const addedDomain = await client.beta.organization.claudeTag.bundles.domains.create(bundleID, { ...params });
const addedTarget = await client.beta.organization.claudeTag.bundles.targets.create(bundleID, { ...params });
const removedDomain = await client.beta.organization.claudeTag.bundles.domains.delete(domainID, { ...params });
```